Every request from a veterinary clinic's intake assistant repeats the same triage guide and sample exchanges, yet the developer puts the pet owner's question first and the guide after it. Prompt caching on the Claude Messages API lets the API resume from a prefix, meaning the opening part of a prompt, so the layout should be reversed. Static content (tool definitions, system instructions, context and examples) belongs at the beginning, and the `cache_control` parameter marks where the reusable part ends. In the Python SDK:

```python
client = anthropic.Anthropic()

response = client.messages.create(
    model="claude-opus-5-6",
    max_tokens=1024,
    system=[{
        "type": "text",
        "text": triage_guide_and_examples,
        "cache_control": {"type": "ephemeral"},
    }],
    messages=[{"role": "user", "content": owner_question}],
)
```

The owner's question now follows the marked block and can vary freely. Claude Opus 5.6 has a minimum cacheable prompt length of 512 tokens on the Claude API.